A dashboard that parses an organization's daily Claude Code metrics has three keys to read at the top of a successful response. The usage records sit in an array named `data`. Whether another page exists is reported by `has_more`, and the token for fetching that page is in `next_page`, which is null when no pages remain. Together these three keys form the 200 response body of the Claude API's beta endpoint `GET /v1/organizations/usage_report/claude_code`, called Get Claude Code Usage Report.

```bash
curl -G https://api.anthropic.com/v1/organizations/usage_report/claude_code \
    -H 'anthropic-version: 2026-10-21' \
    -H "Authorization: Bearer $ANTHROPIC_API_KEY" \
    -d 'starting_at=2026-07-01'
```